A team that logs bugs in Sentry may want Claude Code to find those bugs and fix them automatically. Claude Code reaches outside services like Sentry through servers that speak the Model Context Protocol, or MCP. For discovering and fixing bugs that Sentry has logged, the MCP server to connect is the one named sentry-mcp.